**Test plan for a pipeline that ingests Access Transparency events**

The pipeline under test reads the Compliance API Activity Feed for an organization with Access Transparency, which reports human access to covered Claude API content by Anthropic personnel. It fetches one event type with this request and repeats it for `anthropic_access`:

```bash
curl --fail-with-body -sS -G \
  "https://api.anthropic.com/v1/compliance/activities" \
  --data-urlencode "activity_types[]=cmek_preserve" \
  --data-urlencode "limit=50" \
  -H "x-api-key: $ANTHROPIC_COMPLIANCE_ACCESS_KEY" \
  -H "anthropic-version: 2026-10-21"
```

**Case 1: a late event.** Insert a fixture that becomes visible 2 business days after the access. The export and the SIEM alert must both pick it up, because delivery can take that long and the feed is not real-time.

**Case 2: a matched request.** Give a fixture a `resource_details.id` that exists in the application log. The value is the `msg_...` ID from the `id` field of a Messages API response, so the output must show the stored application, end user, or conversation.

**Case 3: an unmatched request.** Use an ID that the application never logged. The pipeline must keep the event and mark it unmatched, since the join depends on that logging.

**Case 4: type labels.** An `anthropic_access` fixture must be labeled as a human view. A `cmek_preserve` fixture must be labeled as a preservation with no claim that a person acted, because either a reviewer or an automated safety pipeline can start one. Automation initiates no other event type.

**Case 5: no events.** The summary must say that no human view was recorded. It must not say that content was unprocessed, as Anthropic's safety classifiers run without writing `anthropic_access` events.